**Decision guide: is AI Fluency for Scientists the right course for you?**

AI Fluency for Scientists is a Claude Academy course, currently in beta, that teaches scientists to approach their work in an AI-fluent way. Four questions settle whether it fits.

*Do you work in the life sciences?* The course is written for working life scientists, whether they work at the bench, in computation or in the clinic. You can start with no AI experience.

*Do you have about three hours?* The whole program runs to 40 lessons and takes roughly 3 hours.

*Do you need a badge?* AI Fluency for Scientists awards no completion badge, so choose it for the skills and the tools you come away with.

*Do its outcomes match a problem you have?* Take it if you want to do any of these:

- get help analyzing sensitive data without sharing the data
- request answers you can check, with the code, assumptions and sources shown
- hand off an entire workflow and then test whether the result deserves your trust

The course also leaves you with three things that you build yourself:

| Your need | What you build |
|---|---|
| You keep explaining your project | A workspace where Claude already knows your research |
| You want to keep up with the literature | An agent that finds new papers in your field and reports to you every week |
| You cannot tell whether a new model helps you | A five-task benchmark that shows whether the model is better at your work |

A bench scientist who has never used an AI tool and a computational biologist who wants a weekly paper report both fall within the intended audience.